# Two layers of Claude Code policy in Claude for Government

The Claude Code command-line tool is in early access in Claude for Government and needs version 2.1.336 or later. An agency that deploys it works with two separate bodies of settings.

The first is the **managed settings** on each device, which an IT administrator places as a system file, a macOS configuration profile, or a machine-level Windows policy. Their job is to send users to the agency's Claude for Government sign-in, shown in Claude Code as the **Cloud gateway** screen. The second is the **organization's settings** for Claude Code, which are set on the **Config** page.

## How the organization's settings arrive

A gateway sign-in is the only thing that delivers the organization's settings to the command-line tool. Claude Code retrieves them ahead of every start, and again each hour while it is running.

## What takes precedence after sign-in

Once the user has signed in, the organization's settings take the place of the Claude Code policy written in the device's managed settings. Hooks and permission rules are part of that replacement, so rules placed only in the device's managed settings do not govern a signed-in user.

## What the device layer still supplies

The managed settings are not ignored entirely after sign-in. Claude Code keeps reading three things from them:

1. The two sign-in keys, `forceLoginMethod` and `forceLoginGatewayUrl`.
2. Any variable in the `env` block for which the organization's settings give no value.
3. The keys that Claude Code reads from every admin source.

After sign-in, `/status` inside Claude Code shows **API provider** as **Cloud gateway** and lists **Enterprise managed settings (remote)** under **Setting sources**.